Events are what a session in Claude Managed Agents (beta) streams out to the developer's application. A session is one run that references a persisted agent config, and the event stream is its outbound direction. An inbound direction exists as well: the application sends user messages and tool results into the session. An integration therefore has two jobs while a session is active, which are reading the events that arrive and supplying the messages and tool results that go in.